**Message threads on the Claude API: do they replace prompt caching, and are they right for my tutoring bot that edits old turns?**

They don't replace caching; message threads are used on top of it. They address one latency pattern, a long and growing conversation that gets uploaded again on every call. A tutoring session that runs for many turns has that shape, but editing old turns rules your bot out, because threads don't suit code that rewrites history. The other poor fits are one-call tasks and workloads that need context editing or compaction. If your bot only ever added new turns and needed neither of those features, threads plus prompt caching would be the combination to test.